A vice president of engineering has to choose between opening AI coding access to the whole department and testing it with one small group first. Boris Cherny, creator of Claude Code at Anthropic, said he hears this question all the time from engineering leaders: give everyone tokens (the units in which model usage is budgeted) and let them experiment, or start with a pilot in a subset of the organization. In his Office Hours conversation with DoorDash co-founder and CTO Andy Fang, Cherny said the advice he usually gives is to "give everyone tokens because you don't know who the innovation's going to come from." He noted that this is very similar to what DoorDash did when it rolled out Claude Code, and Fang said he agreed 100%.